**Isn't prompt caching only for repeating one fixed prompt?**

*I'm building an IDE assistant on the Claude API. Conversations grow and it runs tools, so no two requests are the same.*

Whole requests don't have to repeat; only the prefix does. Your product matches three of the standard use cases for Claude prompt caching:

- **Coding assistance:** keep relevant sections of the code base, or a summarized version, in the prompt to improve auto-complete and code base Q&A.
- **Agentic tool use:** with multiple tool calls and iterative code changes, each step typically needs a new API call, and caching improves performance across those steps.
- **Extended conversations:** cost and latency fall, especially with long instructions or uploaded documents.

The cached part still has to match exactly, so keep that code context identical between calls.